The top-level `system` field of a Claude API request belongs to the prompt prefix and comes before every turn in `messages`. Prompt caching reuses a prompt only as far as its bytes match an earlier request, so an edit to this field in mid-conversation breaks the match ahead of all the history. Each turn that was cached is then processed again without the cache. On models and platforms that support it, a `role: "system"` message appended to `messages[]` delivers a new operator instruction without that loss.